For two Claude Code login keys, remote settings act as a fallback: their value is used when the MDM policy or managed settings file on the machine leaves the key out. A fleet with any client older than v2.1.299 needs these keys in two places, on the machine and in the server-managed settings delivered from claude.ai. The pair is `forceLoginOrgUUID` and `forceLoginMethod`, the latter with the value `"console"` or `"claudeai"`.